A process already written down in memos and frameworks let one Anthropic team reach a department plugin for Claude Cowork within a single afternoon. Anthropic's guide to how its teams use the product frames adoption as a ladder of five levels, and it says this team skipped rungs more clearly than any other in the company. The team in question is Anthropic's legal team.